**I created a new bundle while connecting our gateway to Claude Tag. That turns it on across Slack automatically, right?**

It doesn't. A bundle you create in a federated connect dialog applies nowhere until you choose places for it, so Claude Tag isn't using that gateway through the bundle yet. The bundle holds the connection and sets where it applies. To activate it:

1. Find the bundle on the **Bundles** tab.
2. Add places under **Where it applies**.
3. Click **Save changes**.

As an alternative, you can choose places from the connector's page. The connection appears as a connector on the **Claude's connectors** tab under **Claude's access** at `claude.ai/admin-settings/claude-tag`.